**Q: We paid a full year of insurance up front. I'm not sure what this is called, but how does Anthropic's finance plugin say to spread the cost out?**

The term is prepaid expense amortization: expensing a prepaid cost over its benefit period. According to the journal-entry-prep skill in Anthropic's Finance & Accounting plugin (anthropics/knowledge-work-plugins), the typical entry debits an expense account, such as insurance, software or rent, and credits prepaid expense. Insurance premiums, typically 12-month policies, are the first of five common prepaid categories that the skill lists. The others are software licenses and subscriptions, prepaid rent if applicable under lease terms, prepaid maintenance contracts, and conference and event deposits. A qualified financial professional should review the entry before posting.